The combination table of a measured latency search on a Claude API workload holds, in one place, the outcome of every combination on every configuration carried forward. A combination is a set of changes switched on together; a configuration is a model, effort level and thinking setting that advanced from the sweep of those three. One adjustment is made as a combination moves between configurations: per-message effort is reset to the levels that the configuration in question accepts.